Ravi is porting a Zoom meeting handler to a music school's custom lesson app built on Zoom Video SDK. The copied code waits for meeting events and reads a meeting identifier, and neither shows up.

Video SDK uses different names. Per the RTMS webhooks reference in the partner-built Zoom plugin (anthropics/knowledge-work-plugins), its RTMS start event is `session.rtms_started`, its stop event is `session.rtms_stopped`, its payload ID is `session_id`, and it needs a Video SDK App. The start event, sent when a session's stream is ready, has this shape:

```json
{
  "event": "session.rtms_started",
  "payload": {
    "account_id": "account_id",
    "object": {
      "session_id": "session_id",
      "rtms_stream_id": "stream_id",
      "server_urls": "wss://rtms-sjc1.zoom.us/...",
      "signature": "auth_signature"
    }
  }
}
```

Ravi replaces `meeting_uuid` with `session_id`, including in the HMAC signature.